**How an unattended refresh reaches a private marketplace over SSH**

No password or passphrase prompt appears while Claude Code looks for new commits in a private plugin marketplace in the background. Whatever authenticates that lookup has to be available already, and Claude Code relies on the user's own configured git credential helpers. This applies once background auto-update, the unattended refresh after a session starts, has been turned on for the marketplace. A user whose marketplace remote is SSH meets the requirement by having the key loaded in `ssh-agent`.